Renata's clean-up script, run under restrictions on Linux, tries to rename a folder that contains a nested git repository. It stops with "Device or resource busy", although the whole project is writable.

That folder is pinned. Anthropic Sandbox Runtime (srt) takes every existing ancestor of a protected path, up to the allowed write root covering it, and makes it a mountpoint. Protected paths here are write-denied paths, read-denied files or directories, and masked credential files. Inside the sandbox, `mv` or `rmdir` on a pinned directory fails with `EBUSY`, and `rm -rf` of a nested repository leaves the pinned directories and protected files behind.

Ordinary work continues. Each pin is buried under the mounts above it and never appears on a lookup path, so reads, writes, creation, renames and hard links inside or across a pinned directory behave normally.